**A Claude plugin for business operations work**

Managing vendors, documenting processes, handling change, planning capacity, and tracking compliance are the five kinds of work that one plugin in the Claude plugin marketplace groups together. Its listing on claude.com sums them up under the goal "Optimize business operations." Anyone searching the marketplace for help across these areas is looking for the plugin called Operations.